No URL has to be exposed for a DM sent to a Discord or Telegram bot to reach Claude. A process on the user's own machine keeps polling the platform's API for new messages and passes each DM it receives into the Claude Code session. This is how a chat platform channel plugin works, a channel being an MCP server that delivers outside events to Claude. The feature is in research preview and needs explicit enablement on Team and Enterprise plans.